# What Claude does with SharePoint, OneDrive, Outlook and Teams: a comparison

The Microsoft 365 connector for Claude, which Anthropic announced on October 16, 2025, is an MCP connector through which Claude reaches a user's documents, communications and calendar. It covers Microsoft SharePoint, OneDrive, Outlook and Teams. Anthropic describes a different kind of material and a different use for each.

| Microsoft product | Material Claude reaches | What Claude can do with it |
|---|---|---|
| SharePoint and OneDrive | Documents across sites and libraries, from project specifications to strategic plans | Search and analyze them, with no manual file upload to Claude |
| Outlook | Email threads | Analyze communication patterns and extract insights from correspondence |
| Teams | Chat conversations, channel discussions and meeting summaries | Search them to surface decisions and track project updates |

**Documents.** With SharePoint and OneDrive, the practical change is that the upload step disappears. A user who wants Claude to analyze a strategic plan held in a SharePoint library does not have to upload that file to Claude by hand.

**Email.** Outlook access is aimed at understanding where things stand. Anthropic lists three subjects that the insights drawn from correspondence can clarify: project status, client feedback and team alignment.

**Team conversation.** Teams access covers what colleagues have said in chats, channels and meeting summaries. Besides finding decisions and following project updates, Claude can use it to understand what a team has been discussing.

Outlook and Teams overlap on projects: email threads can show a project's status, while chats, channels and meeting summaries let Claude track its updates.